**A request is rejected after shortening a tool result**

Your agent code replaces a large, earlier tool result with a one-line summary, and the following Claude API call is rejected. A likely cause is that the rewrite counted as changing history, which made all subsequent thinking blocks invalid. Fix it by removing those thinking blocks as part of the prune, or by letting the server do the trimming through context editing or compaction. The behavior occurs on Claude models that run a preserved thinking check.